**An intake form or dashboard beyond standard views**

A step-by-step intake form or a dashboard may be more than the views in a Fibery workspace can provide. In that situation a user can ask Claude for a custom app built on their Fibery data. Fibery states that the data does not leave Fibery and keeps both its permissions and its history. The capability belongs to the Fibery plugin in the Claude marketplace.